An operations manager at a roofing materials distributor likes the idea of automating some of his reps' chores, but he doesn't want to move them to new software or change every habit at once. His team already works in Badger Maps, a field sales platform.

The Badger Maps (Standard) listing in the Claude marketplace speaks to this worry. According to Badger Maps, Badger AI "brings a new layer of intelligence to the platform your team already uses," so it sits on top of the existing product. Adoption is by opting in: a team picks the features that make sense for its workflow, a range that runs "from AI-built routes to automated CRM updates." The stated aim is that Badger handles the busy work and reps spend more time selling. The manager could therefore opt into the features that suit his team and leave the others.